**Glossary: data-handling terms for strict tool use on Claude Platform**

Adding `strict: true` to a tool definition turns on strict tool use, which makes Claude's tool inputs follow the JSON Schema in that tool's `input_schema`. The five terms below describe what happens to request data when the setting is on.

**Grammar.** This is the compiled form of a strict tool's `input_schema`. The API produces it from the schema that the developer supplies.

**Grammar pipeline.** This is the compilation process itself. Structured outputs, the feature that returns validated JSON responses, runs on it, and strict tools run on the very same one. Because the pipeline is shared, the data handling terms written for structured outputs also govern any tool marked `strict: true`: only the schema is cached, for at most 24 hours after it was last used.

**Schema cache.** This is the temporary store that holds tool schemas. The clock for an entry runs from the most recent use of that schema, and the limit is 24 hours.

**Zero data retention (ZDR).** Under ZDR, neither the prompts in a strict tool use request nor the outputs that Claude returns are stored. The JSON schema is the single item that gets cached.

**Eligible (qualified).** This is the ZDR status that strict tool use carries. It differs from unconditional eligibility, because restrictions apply to the models that Anthropic designates as Covered Models. Anyone who records the status should keep the word "qualified" and the Covered Models restriction with it, since "eligible" alone overstates the terms.